`Content-Disposition` on a Claude Compliance API file download always uses RFC 5987 extended form, for ASCII and non-ASCII names alike:

```
Content-Disposition: attachment; filename*=utf-8''<percent-encoded filename>
```

curl's `-J` (`--remote-header-name`) option does not read `filename*`, so name the saved Claude Enterprise file with `--output`. A script can decode `filename*` or use the `filename` field from the chat messages or Get file metadata response. Treat the name as untrusted either way: keep the base name only, allow only characters safe on your filesystem, and refuse names beginning with `-` or `.`.